An agricultural co-op's crop-report script already calls `claude-sonnet-4-6`. Its maintainer wants to turn the script into a hosted agent that remembers each farm's earlier questions, and he needs to know whether he must change models to do it.

He doesn't. Claude Managed Agents sessions (beta), which are agent instances within an environment that keep conversation history, support `claude-sonnet-4-6`. The complete set of supported models is:

- Sonnet: `claude-sonnet-5-6`, `claude-sonnet-5-5`, `claude-sonnet-5`, `claude-sonnet-4-6`
- Opus: `claude-opus-5-6`, `claude-opus-5-5`, `claude-opus-5`, `claude-opus-4-8`, `claude-opus-4-7`, `claude-opus-4-6`, `claude-opus-4-5-20251101`
- Haiku: `claude-haiku-5-5`, `claude-haiku-4-5-20251001`
- Fable: `claude-fable-5-2`, `claude-fable-5-1`, `claude-fable-5`
- Mythos: `claude-mythos-5-2`, `claude-mythos-5-1`, `claude-mythos-5`, `claude-mythos-preview`

Two of these IDs carry a date suffix, `claude-haiku-4-5-20251001` and `claude-opus-4-5-20251101`, and he should write them in full if he later tries either one. The feature's beta header is `managed-agents-2026-04-01`.